A continuous improvement engineer switches her daily report from a one-day view to a longer period. The scrap figures change but the exception cards do not, and she wonders whether something is broken.

Nothing is. On the short Operations page from the morning-plant-pulse skill in the Claude for Manufacturing plugin, the Day / Week / Month control affects only Output, Downtime, and Scrap, cost and quality. Exceptions cover the whole data window.

The periods are defined around the selected day. Week is Monday to Sunday around that day. Month runs from the 1st through the selected day and is marked "Partial month" until the last day of the month. If a day in the weekly scrap breakdown stands out, she can click it, because clicking a day in any breakdown opens that day.